`fallbacks` takes a list of model entries that the Claude API can turn to when the requested model declines on policy grounds. In the Python SDK it is passed to `client.beta.messages.create` along with the beta flag `server-side-fallback-2026-07-01`. Here Claude Fable 5.2 falls back to Claude Opus 4.8. The parameter is rejected by the Batches API, unavailable on Amazon Bedrock, Vertex AI and Microsoft Foundry, and not listed for Claude Platform on AWS.

```python
response = client.beta.messages.create(
    model="claude-fable-5-2",
    max_tokens=16000,
    betas=["server-side-fallback-2026-07-01"],
    fallbacks=[{"model": "claude-opus-4-8"}],
    messages=[{"role": "user", "content": "..."}],
)
```